**Worked example: matching a terminal mockup to `borderStyle` names in a Claude Code mod**

A designer hands over a mockup for a Claude Code mod's pane. Each framed area will be a `Box`, an element in the tree that the mod's `ui.render` hook returns, and each needs a `borderStyle` that makes the terminal draw the frame shown.

1. The outer frame begins `╔══╗`. Double lines throughout mean `'double'`.
2. The header begins `╒══╕`, double across the top and bottom but thin on the sides. That is `'doubleSingle'`. Had it begun `╓──╖`, thin on top and bottom with double sides, the name would be `'singleDouble'`.
3. Two cards use thin lines. The one with `╭──╮` has rounded corners and takes `'round'`. The one with `┌──┐` has square corners and takes `'single'`.
4. A warning begins `┏━━┓`. Thick lines come from `'bold'`.
5. A note has only a `▎` bar on its left. `'quote'` draws that bar and puts blank cells on the remaining three sides.
6. A placeholder shows `╌╌` with empty corners, which is `'dashed'`.
7. A callout begins `↘↓↓↙`. Arrows pointing into the box are `'arrow'`.
8. The log area begins `+--+`. `'classic'` uses the ASCII characters `+`, `-`, and `|`.

Before nesting these boxes deeply, account for the limits on mods. A tree that goes over the nesting limit or the element limit isn't drawn, and the same applies to the `Raster` cell limit and the `Image` byte limit. Time counts as well: Claude Code skips a hook that exceeds a time limit.